A museum's kiosk server, written in TypeScript, asks Claude for a greeting to show visitors. The developer prints `message.content` directly and gets a data structure on the screen when she expected a sentence.

In the Anthropic TypeScript SDK, `message.content` holds content blocks, each with a `type`. The words are in the `text` field of blocks whose type is `"text"`, so the code loops over the blocks and checks each one:

```typescript
const client = new Anthropic();

const message = await client.messages.create({
  max_tokens: 1024,
  messages: [{ role: "user", content: "Welcome a visitor to the fossil hall." }],
  model: "claude-opus-5-6"
});

for (const block of message.content) {
  if (block.type === "text") {
    console.log(block.text);
  }
}
```

This basic request passes three parameters to `client.messages.create`: `max_tokens`, the `messages` array with one user message, and `model`, here `claude-opus-5-6`. The call is awaited before the reply is read.